**Q: I assumed the nvflare-autofl skill in Claude's NVIDIA FLARE plugin would take my ordinary training script, convert it to federated, set up the deployment and then optimize it. Is that right?**

No, its scope is narrower than that. The `nvflare-autofl` skill in the NVIDIA FLARE plugin is for agent-assisted Auto-FL optimization of an existing NVIDIA FLARE (NVFLARE) job, so the job has to exist already. That job can be in simulation, POC, or production. The skill's description rules out three uses explicitly: "Do not use for code conversion, diagnosis-only work, or deployment setup." Converting your script and setting up a deployment both fall under those exclusions. For the conversion step, the same plugin lists separate skills: `nvflare-convert-huggingface`, `nvflare-convert-lightning` and `nvflare-convert-pytorch`.